`client.Files.Download` fetches a file by id in the Anthropic Go SDK, including files that Claude generated with the code execution tool. It takes a context, the file id and `anthropic.FileDownloadParams{}`, and it returns an `*http.Response`. The bytes are in `file.Body`; copy them to a local file with `io.Copy`, then close the body and the local file.

```go
file, err := client.Files.Download(ctx, id, anthropic.FileDownloadParams{})
if err != nil {
    log.Fatal(err)
}
out, err := os.Create(id)
if err != nil {
    log.Fatal(err)
}
if _, err := io.Copy(out, file.Body); err != nil {
    log.Fatal(err)
}
file.Body.Close()
if err := out.Close(); err != nil {
    log.Fatal(err)
}
```